**Which path does agent memory need on my worker machines?**

*I'm preparing containers for workers that we'll run ourselves against a self-hosted Claude Managed Agents server. The agents must remember things from one session to the next. Anything to add to the filesystem?*

Yes: give the workers a directory at `/mnt/memory`, and make sure that it's writable. A worker is the process that runs an agent's built-in tools, such as `bash`, for an environment. When you run your own workers and want memory kept across sessions, that writable directory is the change that a self-hosted server calls for. It's the same arrangement that memory stores use in self-hosted sandboxes. The condition applies to workers you run yourself. The hosted guide on using agent memory explains the feature itself and has examples.